**Q: I've always wired scenarios with nested IFs in each projection row. Presumably the dcf-model skill has Claude do the same?**

It does not. The dcf-model skill in Anthropic's financial-services repository tells Claude to have the projection rows of a discounted cash flow model reference a consolidation column, such as one labeled "Selected Case", that pulls values from the Bear, Base and Bull scenario blocks. Revenue growth uses this pattern, where `$E$10` is the consolidation column's Year 1 growth:

```
=E29*(1+$E$10)
```

The skill rejects this pattern:

```
=E29*(1+IF($B$6=1,$B$10,IF($B$6=2,$C$10,$D$10)))
```

According to the skill, centralizing the scenario logic is cleaner, easier to audit and prevents formula errors.